Two engineers at a video streaming service disagreed over a failure rate of 2%. One called it minor. The other had been watching the graph for a while and was not so sure.

The checklists of the `incident-investigate` skill in Anthropic's claude-tag-oncall plugin treat growth as its own severity question, and their rule is short: "Trend beats level." A flat 2% is a different problem from 2% that doubles every ten minutes, even though both show the same number at this moment. To tell them apart, Claude is instructed to look at the last few data points, not just the current one. For these two engineers, the useful check is whether the recent readings have held steady or been climbing. Any severity levels the team recorded during `oncall-init` setup still take precedence over this general reasoning.